**New to SPIFFE here. What audience am I supposed to ask Idira SWA for when the token is meant for Claude?**

Ask for `https://api.anthropic.com`. When a JWT-SVID, the identity token from Idira Secure Workload Access (SWA), is exchanged through Workload Identity Federation, its `aud` claim should contain that URL. Its `iss` claim should be the issuer URL that you registered with Anthropic.

If you decode the token and `aud` doesn't match, request the JWT-SVID again with the Anthropic audience. In Python with the `spiffe` library and `SPIFFE_ENDPOINT_SOCKET` set:

```python
from spiffe import JwtSource

with JwtSource() as source:
    svid = source.fetch_svid(audience={"https://api.anthropic.com"})
```

The audience argument is a set of strings. Request only this audience, because another service listed in the token could present it to Anthropic.